The design-space-explore skill in Claude for Manufacturing treats a failed regeneration of a CAD variant as expected rather than as a bug. Its reasoning is that geometry that self-intersects, or a feature that fails to rebuild at a range extreme, happens routinely. Such a failure does not abort the batch. It is reported per variant, together with what failed.